Claude Platform's user profile feature serves organizations that put Claude into a product or service used by people outside their own company. Gateways, routers and resellers all fall within that group. A user profile lets Anthropic separate the Claude API requests of one such customer, called an end customer, from the organization's requests and from those of other customers. Requests that the organization makes for its own usage are a different case: they don't need a user profile.